**What the pre-meeting skill builds and where its material comes from**

Claude for Financial Advisors is an Anthropic plugin for Claude Cowork, published in the GitHub repository anthropics/claude-for-financial-advisors. Its `pre-meeting` skill is a set of written instructions for preparing a client review meeting prep document, complete with agenda, talking points and action items. The review can be quarterly, annual or ad hoc. The skill states its goal as a document "an advisor can read in 10 minutes and walk into the meeting confident."

The material is drawn from systems connected to the session. CRM context comes from Salesforce, Redtail or Wealthbox. Portfolio data comes from Orion Connect, Addepar or Envestnet/Tamarac, and custodial data from the custodian, Schwab. Wealth.com, the estate platform, supplies estate and tax status. Meeting notes come from Zocks, the meeting-intelligence tool, or from the CRM. Gmail or Outlook supplies recent correspondence, and MoneyGuide, the planning platform, supplies the household's plan snapshot. The meeting's topics are researched in a connected research platform, with Capital Group given as an example.

That list is also a boundary. The skill tells Claude to write the prep from these named systems and from what the advisor provides, and from nothing else on its own initiative. Web results, fetched pages, and articles, analyst notes or studies recalled from memory may not be used to add to the prep, fill it out or check it. The skill gives two reasons. A web result is often wrong or lacks the context to help an advisor, and unvetted content that sways a client's decision is a liability in a way that a vetted provider's content is not.